**Automatic redirection by authorization servers**

Automatic redirection of the user agent is something an authorization server SHOULD perform only when it trusts the redirection URI, according to the Model Context Protocol (MCP) authorization specification, version 2026-07-28. For a URI it does not trust, the server MAY inform the user and rely on the user to make the correct decision. Behind both points is a stricter rule: authorization servers MUST take precautions against redirecting user agents to untrusted URIs, following the suggestions in OAuth 2.1 Section 7.12.2.